An IT administrator at a large logistics company had been emailing developers a list of Claude Code settings and asking each person to apply them by hand. She wanted settings the organization manages instead. Claude Code 2.0.68, released December 12, 2025, added support for enterprise managed settings. Updating the software alone did not switch the feature on: the release note told organizations to contact their Anthropic account team to enable it. Her path therefore had two parts. She asked her company's Anthropic account team to enable enterprise managed settings, and she made sure developers were on 2.0.68 or a later version, which each of them could confirm by running `claude --version`.